Lucia coordinates patient transport for a regional hospital and uses Cowork in Claude Desktop. One morning a box titled **Update required** appeared, and its text mentioned Code. She has never written software, so she assumed the message had reached the wrong person.

The message is meant for her. The hospital's Claude Enterprise organization has the HIPAA configuration, which requires Claude Desktop v2.19675.0 or later, a minimum that Anthropic raises over time. Members on an older version see the **Update required** dialog telling them to update Claude Desktop. The dialog's text names Code, but members see it in Cowork too.

What she does next depends on whether automatic updates are on. When they are, the dialog has an **Update now** button that she can select. If her administrator turned automatic updates off, the dialog tells her to ask the administrator until the newer version is provided.